**Q: I run an agent on Claude Managed Agents and want it on Claude Sonnet 5.6. I follow the Claude Sonnet 5.6 migration guide like everyone else, right?**

That guide is for a different kind of integration. The Claude Sonnet 5.6 migration guide covers Messages API code, such as a Python application that calls `client.messages.create` with `model="claude-sonnet-5-6"`.

Claude Managed Agents has its own separate steps for moving an agent to a new model, and those are the ones to follow for your agent. If your project includes both a managed agent and direct Messages API calls, use the Managed Agents steps for the agent and the Claude Sonnet 5.6 migration guide for the direct calls.